`custom_tool_use_id` and `content` are the two fields, besides `type`, in the `user.custom_tool_result` event that answers a custom tool call in Claude Managed Agents (beta). The first takes the `id` of the `agent.custom_tool_use` event in which the agent asked for the tool. The second holds the tool's output as a list with a text block. With `event` as the incoming call and `result` as the output string, the Python dictionary is:

```python
{
    "type": "user.custom_tool_result",
    "custom_tool_use_id": event.id,
    "content": [{"type": "text", "text": result}],
}
```